`claude remote-control`, the Claude Code command that starts Remote Control in server mode, checks workspace trust before it starts. In a directory you haven't trusted yet, it prints what trusting the directory turns on and then asks:

```
Trust <directory>? [y/N]
```

Answering `y` saves your choice. The exception is your home directory, where the answer is not saved. The question can be asked only when standard input and output are both a terminal.